**Q: Can I send a colleague a link to one specific event in a Claude Managed Agents session, rather than pasting logs into chat?**

You can. The Console has a session viewer for Claude Managed Agents (beta), and it supports a deep link to a single event through this query parameter:

```
?event={event_id}
```

Replace `{event_id}` with the ID of the event in question. The viewer is also useful well beyond that one event, and none of it requires writing code. It displays the session's transcript, per-tool stats, cost and threads, so your colleague can read what led up to the event and see what the session spent.